**`GET /v1/skills`: header requirements**

`GET /v1/skills` reports which Agent Skills are available on the Claude API, and the request is sent without a beta header. Agent Skills are bundles of task-specific instructions and files that Claude loads when they are relevant, such as Anthropic's pre-built `pptx`, `xlsx`, `pdf` and `docx` skills. A Messages API request selects among available skills through the `skills` list of its `container` parameter.

```
GET /v1/skills
```